**Requirements list: checking end customers for ZDR on Claude Platform**

The eligibility check for offering zero data retention (ZDR) to your own customers ("end customers") needs these items:

- Legacy ZDR, only if you separate traffic by workspace
- Accepted **Platform Zero Data Retention terms**
- A list of your end customers, with each company's legal name and primary domain
- A user profile for each end customer you mark
- Credentials

Anthropic's eligibility list becomes available only after your company accepts the terms.